The Zoom plugin's `rest-api` skill is where explicit meeting CRUD (create, read, update, delete) operations are sent. According to the plugin's `zoom-mcp` skill, the current Zoom MCP (Model Context Protocol) tool surface does not expose deterministic meeting create, update or delete tools. Its rule on this point is headed "Use REST for deterministic meeting CRUD".